The Pixeltable plugin in the Claude marketplace includes two specialist agents: a Pipeline Architect and a Debugger. The first designs Pixeltable schemas, and the second diagnoses failing or stale pipelines. According to the plugin's listing, both agents encode Pixeltable-specific best practices and anti-patterns so that users avoid common pitfalls when working with the framework.